**Why a Dockerized MCP Inspector forgets its servers**

Saved MCP servers, OAuth state and secrets vanish between runs of `ghcr.io/modelcontextprotocol/inspector` when the container is started with `--rm` and no volume, because they are stored in the writable layer that `--rm` throws away. A volume fixes this, with one caution: once it is mounted, the MCP Inspector stores secrets in a file, which stays plaintext if no key is supplied. The path to mount is `/home/node/.mcp-inspector`, and the flag to add to `docker run` is `-v mcp-inspector-data:/home/node/.mcp-inspector`.